During inner TLS, the encrypted session between Anthropic and your tunnel proxy, Anthropic validates the certificate that the proxy presents. A certificate that Anthropic doesn't accept leaves its trace in the proxy's own logs. The line to search for is `tls handshake failed`. This applies to MCP tunnels on Claude Platform, which are in research preview, and it directs attention to the certificate's expiry, its Subject Alternative Name, and the registration of its signing CA.